**Testing how a card or an AI Catalog is served**

Twenty is the limit on how many cards the MCP Inspector web client examines from a domain's AI Catalog, the file at `/.well-known/ai-catalog.json` that lists Server Cards; the remainder appear as skipped. A single Server Card, the JSON document describing one remote MCP server, can be examined too. Start from the import dialog by switching its split button to **Check**, or from **Connection Info** by choosing **Run hosting checks** in the card's section. Either route, available from Inspector 2.21.0, opens the report titled **Server Card Hosting Checks**.